**Q: I've spent years mastering one technique. I assume the Bio-Research plugin's problem-selection skill would tell me to just pick whatever question that technique answers best?**

No, the scientific-problem-selection skill in Anthropic's Bio-Research plugin lists that habit as an ideation trap called "The Truffle Hound." The warning is against becoming so good at one system or technique that you fail to ask questions of biological import. It gives a contrasting pair. The weak question is "What is the role of p190 RhoGAP in wing development?" The better one is "How do signaling pathways and cytoskeleton coordinate to control wing development?" The self-check for this trap is whether your question is driven by biological curiosity or by what you are technically capable of doing.